**Q: My tests fake HTTP with `MockTransport` and a handler function, with no patching library involved. Do I still need the `alias_httpx()` pytest plugin for `anthropic` Python SDK 1.x?**

No. Transport-level fakes only need the import swap from `httpx` to `httpx2`, the fork that SDK 1.x runs on. Build the client as `httpx2.Client(transport=httpx2.MockTransport(handler))`, with the handler typed to take an `httpx2.Request` and return an `httpx2.Response`.

```python
import httpx2

def handler(request: httpx2.Request) -> httpx2.Response:
    ...  # your existing fake response logic

http_client = httpx2.Client(transport=httpx2.MockTransport(handler))
```

The swap itself is required, since an old `httpx` client passed as `http_client=` raises `TypeError` at construction. In tests, `httpx2.alias_httpx()` is the fix for tools that patch `httpx`, such as `respx`, `pytest-httpx` and `vcrpy`.